**Questions from platform teams about deploying the Claude apps gateway**

The Claude apps gateway is a self-hosted service that signs Claude Code developers in and forwards their requests to a model provider. Network and database administrators each have a part in its deployment.

*Can the gateway have a public address?*
Claude Code's `/login` refuses one, because a trusted gateway can push settings that run commands on developer machines. Place it behind an internal load balancer or VPN, under a hostname resolving to private IPs only. An organization whose internal network uses public IPv4 space that it owns can declare those blocks instead.

*Our laptops set `HTTPS_PROXY`. Does that matter?*
It matters when `HTTPS_PROXY` or `HTTP_PROXY` applies to the gateway host. Sign-in then requires either that the proxy's hostname resolve to private addresses or that developer machines list the gateway host in `NO_PROXY`. Where a machine also defines `no_proxy` in lowercase, the host belongs in both variables. Otherwise model requests keep going through the proxy.

*Why does the gateway's PostgreSQL role need to create and alter tables?*
The gateway runs its own schema migrations at boot, using that role.

*How can we tell that the migrations ran?*
Watch stderr. On a fresh database, a `config.load` event comes first, followed by a "waiting for migration lock" line, then "migration N applied" lines such as `migration 1 applied`, a startup banner, and finally `claude gateway listening on http://0.0.0.0:8080`.

*What if the lock line persists?*
Another replica may be migrating. Check `pg_locks` for key 6775156.